**Q: Quick sanity check before I create an Enterprise Admin API key. As an organization owner, what's my full menu of scopes?**

Your menu has four items, all from the Compliance API: `read:compliance_activities`, `read:compliance_user_data`, `read:compliance_org_data`, and `delete:compliance_user_data`. A scope is a permission attached to the key, and organization owners can select only these four.

Two conditions come with them. The key has to be for your own organization, and the scopes work only while the Compliance API is on, so a key holding all four does nothing through them when that API is off. Any other scope or organization goes through the primary owner.